`resultType` is required in results under the Model Context Protocol (MCP) specification 2026-07-28, but servers implementing earlier protocol versions do not include it. For backward compatibility with those servers, clients MUST treat an absent `resultType` as `"complete"`, the value meaning that the request succeeded and the result contains the final content. A client reads this response as complete:

```json
{ "jsonrpc": "2.0", "id": 1, "result": {} }
```